**Curious about the mechanics: what actually happens behind the Sign in button for Claude Platform on AWS?**

It's a token handoff. When you click **Sign in** on the Claude Platform on AWS page of the AWS Console, AWS issues a JWT (JSON Web Token) and redirects your browser to `platform.claude.com`, the standard Claude Console. If you've never signed in before, the platform creates your Claude Console user at that moment, which is called just-in-time provisioning.

Once you land, the Console is scoped to your Claude Platform on AWS organization. To confirm that you came in this way, check the bottom-left corner of the sidebar for the **Account managed by AWS** indicator.